`COMPOSE_PROJECT_NAME` carries the custom project name of a self-hosted Claude Managed Agents stack on Docker Compose. Export it in the terminal where you run Compose commands, as part of setting up that terminal before you redeploy an old release or put the idle cleanup limit back. The step is needed only when your stack has a custom project name.